`hosts_truncated` and `ports_truncated` are flags on two Claude Tag Activity Feed events, `ccr_agent_proxy_rule_created` and `ccr_agent_proxy_rule_updated`, which describe a domain entry after a change. `hosts_truncated` is `true` when a long list of hosts was cut, and `ports_truncated` is `true` when a long list of ports was cut. A `true` value means that the matching `hosts` or `ports` field is partial. The Claude Tag API is in beta and open to Claude Enterprise organizations only.